**Measured figures pick what gets postponed**

More candidate setups than room is one possible state of a Claude model, effort and thinking comparison. The ones postponed are the highest by measurement, in cost and in seconds per task, and listed prices play no part. Every model still appears at its default settings. The candidates that remain run on a stratified task subset, fixed beforehand in the decision rules, which retains the hardest tasks and is big enough for the percentile being tracked. This screening stage is the quick first pass.